**Headers accepted by List Memory Stores**

`anthropic-version`, `anthropic-beta` and `anthropic-workspace-id` are the three optional headers of List Memory Stores (`GET /v1/memory_stores`), a beta endpoint of the Claude API. `anthropic-version` is a string, `anthropic-beta` is an array of `AnthropicBeta` values (beta names), and `anthropic-workspace-id` is a string. The example request to `api.anthropic.com` sets the first two as follows:

```
anthropic-version: 2026-10-21
anthropic-beta: agent-memory-2026-07-22
```